At the start of each term, a university administrator runs a script that creates a Zoom meeting for every course section. Partway through the batch, the calls begin coming back with status 429.

She has hit a rate limit. The Zoom plugin, a partner-built plugin in Anthropic's knowledge-work-plugins repository, explains in its known-limitations reference that Zoom's endpoints for creating and updating meetings are classed as "Heavy," which means their limits are stricter. A loop that creates many meetings quickly runs into them.

Two changes follow from the reference. First, the script can read the response headers, which show the remaining quota. Second, it should implement exponential backoff for 429 errors: after a rejected call it waits before retrying, and the wait grows longer after each further rejection. Later updates to those meetings fall under the same Heavy class.